Bookings and purchases made through the Claude apps are meant to involve a check with the person first. Anthropic's wording on April 23, 2026 was that "before it books or purchases something on your behalf, it's designed to check with you first." Suggesting apps and offering recommendations is Claude's part, while control over its actions remains with the user. This is how Anthropic framed user control for Claude connectors, the links between Claude and outside services.